Leila's team uses the Claude Agent SDK behind two features: a chat panel in a web app, and a job whose structured results are read by another program. Nobody who triggers either one sees a terminal, and she is unsure whether Claude Code's own prompt still makes sense.

Both features have what is called a different surface from Claude Code, meaning the output isn't read in a terminal by the person who triggered it. Chat UIs, structured-output consumers and non-coding automation all fall in this group. Each needs a prompt that matches how its output is rendered and reviewed, so Leila should pass a custom string as `systemPrompt` (TypeScript) or `system_prompt` (Python) instead of the `claude_code` preset.

The SDK sends only that string, so she must include any tool guidance and safety instructions the agents need. Unattended coding automation is an exception that still fits the preset.